A data analyst at a biotech company gets a collaborator's single-cell file and suspects that its gene list doesn't match the one the company's trained model saw. She wants to check before mapping anything.

The scArches reference in the scvi-tools skill of Anthropic's bio-research plugin (`scarches_mapping.md`) marks matching genes to the reference as "CRITICAL". In scArches, the reference is the pre-trained model and the query is the new data. The steps are to compare `reference_model.adata.var_names` with `adata_query.var_names`, check the overlap with `.intersection()`, and subset the query:

```python
adata_query = sc.read_h5ad("query_data.h5ad")

reference_genes = reference_model.adata.var_names
query_genes = adata_query.var_names

common_genes = reference_genes.intersection(query_genes)
print(f"Overlap: {len(common_genes)}")

adata_query = adata_query[:, reference_genes].copy()
```

Printing the overlap tells her how many genes the two share. On genes absent from the query, the file notes that they are filled with zeros automatically by `prepare_query_anndata`.